**Comparison: a server pause and an approval stop in a Claude API agent loop**

An agent that books refunds and also searches the web can halt mid-task for two unrelated reasons. One stop should be passed through without human input, and the other exists to collect it.

| | Server pause | Approval stop |
|---|---|---|
| `stop_reason` | `pause_turn` | `tool_use` |
| Cause | The API's sampling loop for server-side tools (web search, code execution) reached its iteration limit | Claude requested one of your functions, and it is destructive |
| Who runs the tool | Anthropic's infrastructure | Your code |
| Next step | Append the response unchanged as an assistant message, then request again | Get a person's decision before calling the function |
| User message added | None | One holding the `tool_result` with the matching `tool_use_id` |

After a server pause, the conversation ends on the assistant's content. The API finds the trailing `server_tool_use` block there and resumes, which is why a "Continue." message from the user must not be added.

The approval stop belongs in a manual loop, one that your code writes in place of the SDK tool runner (beta). The check sits inline, immediately ahead of the refund function. An application already built on the runner uses its SDK's own gating point. `runner.PushMessages(...)` in C# doesn't stop a function from running, so the gate goes in `Run`, which returns a "user declined" result. Go's `AppendMessages` doesn't take over from the loop, so the tool's handler does the checking.